**I always assumed MCP was designed to be stateless from day one, with each call standing on its own. Is that wrong?**

That is mistaken. When SEP-2575, "Make MCP Stateless", was created on 2025-06-18, it described the Model Context Protocol (MCP) as not stateless by default. The specification at that time required an initialization handshake, an opening exchange that set up session state between the client and the server. That state then persisted for as long as the connection lasted. Changing this default was the purpose of SEP-2575. The proposal is now Final and kept as a historical record, so check the current MCP specification and its changelog to see what the protocol requires today.